**What URL do I hit to add a network rule to a Claude Tag Bundle?**

Send a POST request to `https://api.anthropic.com/v1/organizations/claude_tag/bundles/$BUNDLE_ID/domains`. Replace `$BUNDLE_ID` with the Bundle's identifier, which starts with `capp_`. This is the Create Bundle Domain endpoint, one of the beta Claude Tag organization endpoints in the Claude API.

The rule you create is called a Bundle Domain. It allows or blocks requests in the sessions that can use that Bundle. In an Anthropic-hosted environment, it has no effect on Claude's fetch tool or on API requests and Git operations on GitHub. If the call times out or returns a 5xx, you can send it again. A 409 on the retry means the Bundle Domain was already stored.